**Java can't resolve `BedrockBackend`. Where does it come from, and where does it go?** *Trying to reach Claude Opus 4.6 on Amazon Bedrock.*

Import it from `com.anthropic.bedrock.backends`, and make sure your build has both `anthropic-java` and `anthropic-java-bedrock` at version 2.x. You pass it to the client builder's `backend` method:

```java
import com.anthropic.client.AnthropicClient;
import com.anthropic.client.okhttp.AnthropicOkHttpClient;
import com.anthropic.bedrock.backends.BedrockBackend;
import com.anthropic.models.messages.MessageCreateParams;
import com.anthropic.models.messages.Message;

void main() {
    AnthropicClient client = AnthropicOkHttpClient.builder()
        .backend(BedrockBackend.fromEnv())
        .build();

    MessageCreateParams params = MessageCreateParams.builder()
        .model("global.anthropic.claude-opus-4-6-v1")
        .maxTokens(1024L)
        .addUserMessage("What is the capital of France?")
        .build();

    Message response = client.messages().create(params);
}
```

The parameters name the model, set max tokens to 1024 and add one user message, and `client.messages().create(params)` sends the request. Staying on 2.x matters because models numbered 4.6 or lower don't support API version `2026-10-21` on Bedrock.